An engineering manager's team opens a fresh public Slack channel for every outage, and someone has to remember to invite Claude each time. In the middle of the night, nobody does.

Claude Tag has auto-join channel patterns for this. An Owner of the Claude organization sets a pattern, and Claude joins a public channel whose name matches when that channel is created or renamed. If the team names its outage channels consistently, Claude arrives without an invite.

Channels that already exist are covered by a related setting. When an Owner adds a channel-name prefix for on-call, Claude also joins matching public channels that are already there. Both mechanisms apply to public channels; Claude cannot add itself to private ones this way. In Slack's audit log, these joins appear as the Claude app with no inviter shown.